Parent organization owner and parent organization admin are the roles that handle keys under Centralized Management, the admin keys that work across all organizations under a parent. Which role may create or delete a key on admin.claude.com follows from the key's scopes:

* **Compliance API scopes:** parent organization owner
* **Group scopes only:** parent organization owner or admin

So an admin can't create a key there that carries Compliance API scopes.